**`addRules`, `replaceRules` and `removeRules` entries in Claude Code**

`addRules`, `replaceRules` and `removeRules` are types of permission update entry that a Claude Code `PermissionRequest` hook can return in `updatedPermissions` when it allows a request. All three take `rules`, `behavior` and `destination`. `addRules` adds rules whose `behavior` is `"allow"`, `"deny"` or `"ask"`. `replaceRules` replaces all rules of the given `behavior` at the `destination` with the provided `rules`. `removeRules` removes matching rules of the given `behavior`.

```json
{
  "type": "addRules",
  "rules": [{ "toolName": "Bash", "ruleContent": "npm test" }],
  "behavior": "allow",
  "destination": "localSettings"
}
```